While wiring a timeline viewer into his company's MCP server, an engineer knows that he has to state the origin his interface is served from, but he can't tell whether the setting belongs on the tool, the server, or somewhere else.

For an MCP App, which is interactive UI that an MCP server renders inside a Claude conversation, the setting is the `Resource._meta.ui.domain` field. It holds the sandbox origin that the app is served from. It goes on the content item that the server's `resources/read` handler returns, together with the rest of that resource's `_meta.ui`. Each host defines its own format for the value, and Claude's is the first 32 hex characters of the SHA-256 of the server URL plus `.claudemcpcontent.com`. If Claude shows an error instead of the app after he sets it, Troubleshoot MCP Apps is the page to check.